**Q: Quick check on srt under Linux: `denyRead` of `/` plus `allowRead` of `/` leaves everything readable?**

Yes, that pair denies nothing. In Anthropic Sandbox Runtime (srt) on Linux, a read deny of the root directory is expanded into the root's children, and an `allowRead` of `/` covers every one of those children. Since `allowRead` takes precedence over `denyRead`, each expanded deny is lifted.

```
denyRead: ["/"], allowRead: ["/"]
```

To hide a broad area while keeping part of it readable, make the allow narrower than the deny, as in `denyRead: ["/Users"], allowRead: ["."]`, which blocks all of `/Users` except the workspace.